Claude Opus 4.7 marks the dividing line for converting tokens into words, because Claude's current tokenizer arrived with it. On that tokenizer, roughly 555k words or 2.5M Unicode characters make up 1M tokens. Models that came before it fit about 750k words into the same 1M tokens. All of these figures are approximations.